**How do I turn off prompt caching in Claude Code for everyone at my company?**

Set the `DISABLE_PROMPT_CACHING` environment variable to `1` in Claude Code's managed settings. That variable switches off prompt caching for all models, and placing it in managed settings makes it the policy for your organization.

Expect a tradeoff. Prompt caching is how Claude Code reuses content the API has already processed, and the re-read is billed at the model's cached token rate, which is below the standard input rate. With caching disabled, the API reprocesses the full conversation history on every turn, so Claude Code becomes slower and less cost-efficient. Turning it off is occasionally useful when you are debugging caching behavior with a specific model or provider.